ElevenLabs provides AI-powered speech-to-text and text-to-speech APIs for creating natural-sounding voice applications, according to the ElevenLabs cookbook in Anthropic's claude-cookbooks GitHub repository. The cookbook names two of the advanced features that ElevenLabs offers: voice cloning and streaming synthesis. It combines this speech processing with Claude's responses to build a low-latency voice assistant.